**Briefing: reading a plan produced by /sprint-planning**

Teams using the product-management plugin from Anthropic's anthropics/knowledge-work-plugins repository can draft sprint plans with its /sprint-planning skill. The plans follow a Markdown template, and this briefing explains what a reader will find in one.

The opening lines identify the sprint:

```markdown
## Sprint Plan: [Sprint Name]
**Dates:** [Start] — [End] | **Team:** [X] engineers
**Sprint Goal:** [One clear sentence about what success looks like]
```

The goal is limited to a sentence for a reason given in the skill's tips, which recommend one clear sprint goal: "If you can't state it in one sentence, the sprint is unfocused."

After the header come Capacity, Sprint Backlog, a line setting planned capacity against sprint load, Risks, Definition of Done and Key Dates, in that order. The last three tell a reader what could go wrong, what counts as finished and when things happen.

Risks appear in a three-column table. Each row names a risk, describes its impact and states a mitigation.

The Definition of Done is a checklist of four items. Code has to be reviewed and merged, tests have to be passing, documentation has to be updated if that is applicable, and the work needs product sign-off.

Key Dates pairs a date with each of four events: the sprint start, a mid-sprint check-in, the sprint end with its demo, and the retro.